**The `owner_pinned` field in the Claude for Government Compliance API**

`owner_pinned: true` appears on the Compliance API's `user.role_changed` activity when a Primary Owner or tenant administrator makes a member an Owner even though group mappings make that member a User. Claude for Government added this ability in release 2026.11.13.1. The same release changed the **Users** page so that Owners can't choose **Owner** where group mappings would undo the choice.